**Two headcounts that disagree**

For a leadership briefing, Gabriel pulled two adoption numbers from the **Analytics** page in the Claude government organization admin portal: 620 from one place and 540 from another. He needs to explain the gap before someone asks.

The first number came from the **Members with usage** tile on the **Breakdown** tab (beta), and the second from the **Active users** section. They can differ for three reasons:

- **Who counts.** The tile includes members who only opened Claude Desktop. **Active users** leaves them out, since a user is active only if Claude answered them at least once in the period.
- **Which periods.** **Active users** covers fixed daily, weekly, and monthly periods, which are different from the days chosen on **Breakdown**.
- **Which seats.** **Active users** shows one kind of seat tier at a time, either **Anthropic-managed tiers** or **Self-managed tiers**.

Gabriel labels each figure with its definition.